A reporting developer at an insurance broker wants to split several model-written analyses by heading and load them into matching slide templates. His parser looks for "Priority 1", works on two reports, and finds nothing in the others.

The same variation appears in the Claude Cookbook notebook "Basic workflows" (December 19, 2024, Python sample code, not production code). Its parallelization example sends one identical prompt in concurrent LLM calls, asking only for "clear sections and priorities". In the published sample output, the layout differed between calls. The Customers and Suppliers analyses used high and medium priority headings, while the Employees and Investors analyses used "Priority 1/2/3" headings.

Timeline ranges differed as well: Customers used 0-3, 3-12 and 12+ months, Employees 0-3, 3-6 and 6+, and Investors 0-6, 6-18 and 18+. With that prompt, his parser cannot assume that every result shares the same headings or time ranges.